**Using Claude Code's pull request commands with a company's own server**

Teams that run GitLab or Bitbucket on their own server, rather than on the public host, can still have Claude Code work on their pull requests. The self-hosted server has to be connected, and you do that at the Claude Code prompt in your local clone. Type `/ship` or `/steward` followed by the web address of your repository; that address is the argument that makes the connection.